**Back-of-envelope estimate: from a word count to an input bill on Claude Mythos 5, Opus 5.6 and Sonnet 5.6**

A verified research group holds about 277,500 words of published security advisories and wants to know what sending them as one prompt would cost.

*Words to tokens.* The current tokenizer, which arrived with Claude Opus 4.7, fits about 555k words (2.5M Unicode characters) into 1M tokens. The collection is half of that, so roughly 500k tokens. Using the older ratio of about 750k words per million, which applies to models before Claude Opus 4.7, would give 370k tokens and an estimate about a quarter too low.

*Fit.* Claude Mythos 5, Claude Opus 5.6 and Claude Sonnet 5.6 each have a 1M-token context window and 128K max output, so the collection fits in all three.

*Base input cost for 500k tokens.*

| Model | Input / output per MTok | One pass of input |
| :-- | :-- | :-- |
| Claude Mythos 5 | $10 / $50 | $5.00 |
| Claude Opus 5.6 | $4 / $20 | $2.00 |
| Claude Sonnet 5.6 | $2 / $10 | $1.00 |

*Caching on Claude Mythos 5.* Storing the collection in the prompt cache for reuse costs more than the $5.00 plain pass: $6.25 at the 5-minute write rate of $12.50 per million tokens, or $10.00 at the 1-hour write rate of $20.

*Differences besides price.* All three models think adaptively with thinking always on. On the Claude API, Claude Opus 5.6 and Sonnet 5.6 default to effort `medium` where Claude Mythos 5 defaults to `high`. Their reliable knowledge cutoff is October 2026, compared with January 2026 for Claude Mythos 5.